A language-learning app asks Claude to prepare a lesson using two slow tools, one generating a quiz and one recording audio. The quiz result is delivered, but the teacher's screen shows nothing until the audio is done. The app renders only `text` blocks.

With async tools on the Claude Messages API, Claude can report on one finished call and then call `wait` for another still marked `status: "running"`. The report is then text written before a tool call. On some models, such text, including text before `wait`, can come back as a `thinking` block, and at the default `thinking.display` on those models the block is empty. "Progress updates between tool calls" on the Thinking docs page covers the models and settings. If the teacher has to see the quiz report, give Claude a tool that sends the user a message, declared in `tools` on the first request.